`mailchimp-contact-import-qa` is a skill in Mailchimp Skills – Automations.app, which is listed as a plugin in the Claude marketplace. Working from a sanitized CSV, it prepares a Mailchimp contact import or cleanup. The listing says that it validates five things: field mappings, consent provenance, suppression records, duplicates and safe defaults.